A build engineer named Tomasz maintains a git hook that used to pick up an API key from the environment it was launched in. After his team updated their coding assistant, the hook sometimes reported that the key was missing, and he wanted to know why.

Claude Code 2.1.323 changed how it launches some of its own helper processes. Its own ripgrep (the file search program) and most of its internal git commands now run without most of Claude Code's sign-in tokens and API keys. Anything started beneath such a git command, including a credential helper or a hook, therefore no longer finds those secrets.

The qualifiers matter when Tomasz debugs this: the change covers most internal git commands and most tokens and keys, not every one of them. His hook can't count on inheriting them in those cases.